**Porting code written for `POST /v1/responses` to Claude**

If an application was written against OpenAI's Responses API, a new base URL, key and model name are not enough to run it on Claude. Calls to `POST /v1/responses` have no support in the Claude API's OpenAI SDK compatibility layer, the feature that lets an official OpenAI SDK reach Claude models. Those calls must be rewritten for the endpoint that the layer does handle: Chat Completions, at `POST /v1/chat/completions`.